OCSF, short for Open Cybersecurity Schema Framework, is an open schema for security events, and Anthropic defines how Security posture activities from the Compliance API translate into it. The translation is work that your own pipeline performs. The order is fixed: read the activities from the Compliance API, convert each one to its OCSF class and attributes, and only then store the result. Anthropic's mapping is written for OCSF 1.6.0.